**Why do a couple of the model strings end in a long number? I'm writing down Haiku 4.5 and Opus 4.5 for Claude Models on Google Cloud (Anthropic managed) and want them exact.**

Those two models have IDs with a date suffix, and the suffix is part of the ID:

- Claude Haiku 4.5: `claude-haiku-4-5-20251001`
- Claude Opus 4.5: `claude-opus-4-5-20251101`

They match the Claude API's IDs, as every model ID on this offering does.

Before you build on Claude Opus 4.5, note that it is deprecated. Claude Models on Google Cloud (Anthropic managed) follows the Claude API's model lifecycle schedule, so the dates to plan around are the Claude API's published model deprecation dates.